**Overwriting an unread file in Claude Code**

Whether Claude Code lets a model overwrite an existing file without reading it during the session depends on the model. Since version 2.1.228, newer models are allowed to do so, while older models still have to read the file beforehand. The Edit tool already had these rules, and the 2.1.228 release applied them to the Write tool.